**Ten releases back, but not below 2.1.341**

An SSH host in a third-party (3P) deployment doesn't always need the exact Claude Code version that Claude Desktop requests. Starting with v19.28495.1 on 2026-12-15, a version as many as ten releases behind became acceptable, provided that it is 2.1.341 or newer. Organizations that based their setup on Anthropic's sample launcher have to update it before they benefit. The allowance covers SSH sessions that start through the organization's own launcher on the host.